**Q: What does "This document's Claude add-in script is out of date" mean? Is there an update I'm supposed to download?**

The message means that Google is still serving an older version of the extension to this particular file. It comes from Claude for Google Workspace, the beta extension that puts a Claude sidebar in Google Docs, Sheets, and Slides.

The fix is a reload, not a download. Reload the file, then reopen Claude through Extensions > Claude > "Open Claude". If the message persists for more than a few minutes, try again later.